**Our ingress redirects HTTP to HTTPS and rewrites to a canonical hostname on every service. I assumed that was harmless for the Claude apps gateway too. Is it?**

It isn't harmless for two kinds of request. Claude Code does not follow redirects on calls to the gateway's device-authorization endpoint or its token endpoint. If an ingress or load balancer rule answers those calls with a redirect, sign-in fails and token refresh fails as well.

Both of your rules are examples of the problem: an HTTP-to-HTTPS rewrite and a host-canonicalization rewrite can each redirect those requests. Review the ingress configuration and make sure traffic bound for these two endpoints reaches the Claude apps gateway without being redirected.